One filename went into the command, yet the preview lists four changes. The developer, who works on a car-dealership lead router built with Claude Managed Agents, wonders where the other three came from.

This is how `ant apply` works. The Anthropic CLI command (`ant` 2.18.0 or later) applies the files passed to it plus everything those files reference, in dependency order, filling in the IDs. A deployment file therefore brings along the agent and environment that it names by path. The plan also covers whatever `claude-lock.json`, the record of synced resources, already tracks, so it can create or change resources never named on the command line.

A dry run shows the whole plan with every field and changes nothing:

```sh
ant apply --dry-run -v deployments/nightly.md
```

A coding agent that sees the plan touch anything it did not write stops and asks the user.